**Q: For a Claude for Manufacturing custom connector, I figured we'd just use my own ERP username and password since I already have access. That's fine, isn't it?**

No, the plugin's custom-connector skill rules out both parts of that. Step 6 allows tokens and OAuth only, never a password. It also requires a dedicated integration user instead of someone's personal login, so that access can be revoked without locking a person out. Two more rules apply to the access itself: it gets the narrowest scope that does the job, and it stays read-only unless a write is genuinely required and has been approved.